A privacy team that wants a new Privacy Impact Assessment (PIA) written in its own format can use Anthropic's privacy-legal plugin, published in the GitHub repository anthropics/claude-for-legal. During cold-start, the plugin's first-run interview, the team supplies a seed PIA, and the plugin learns its structure. When a new feature, product or processing activity later needs assessing, that learned structure shapes the new document. The skill that writes it is named `pia-generation`.